**The build server is allowed, but the machine in front of it isn't**

Kofi, a platform engineer, permitted his team's build server, but developers reach it through an intermediate machine, and Claude Desktop refuses the connection. The error card's details read:

```text
SSH host "bastion.corp.example.com" is not allowed by your organization's managed settings. It is a jump host on the way to "build01".
```

The intermediate machine is a jump host. In Claude Desktop SSH remote sessions, a connection is blocked when `sshHostAllowlist` has no entry for the host or for one of its jump hosts.

The message contains two names. The first, `bastion.corp.example.com`, is the jump host, and the second, `build01`, is the destination. Kofi first reads Anthropic's warning under "Jump hosts and the allowlist" for Claude Desktop. Then he adds the first name in the details to `sshHostAllowlist`.